# Side by side: automated scan and manual checklist for Agent Skills

Enterprises have two ways to examine a custom Agent Skill, a directory of instructions and optional scripts for Claude. One is Skill content scanning, an automated check that Claude Enterprise organizations can turn on. The other is the eight-step review checklist, which a person completes.

| | Content scanning | Review checklist |
| --- | --- | --- |
| When | On upload or edit by members in claude.ai or Claude Cowork, after the setting is on | Before deploying any Skill |
| Focus | Signs of malicious behavior, including hidden code execution, data sent to an outside service, and instructions that tamper with Claude's safeguards | Begins with reading `SKILL.md`, all referenced markdown files, and bundled scripts or resources |
| Skills present before switch-on | Not scanned | Not limited by the setting |
| Skills API (`/v1/skills`) uploads, Claude Console included | Not scanned | Relied on, with version pinning |

The scanning column has a further gap. It doesn't apply to organizations with certain data handling configurations, such as customer-managed encryption keys (CMEK), zero data retention (ZDR), or HIPAA readiness.

The checklist makes no distinction by author: a Skill from an internal contributor goes through it just as a third-party Skill does.

Turn scanning on if your organization has it, and keep the checklist, because the scan is a complement and not a replacement. For Skills deployed on the Claude API, which scanning doesn't cover, the checklist and version pinning are the controls to rely on.